# Worked example: moving a Claude Code plugin to a newer dependency release

Priya maintains `deploy-kit`, a Claude Code plugin that calls an MCP server supplied by the `secrets-vault` plugin. That makes `secrets-vault` a plugin dependency: another plugin that hers relies on. Claude Code lets her attach a version constraint to it, which is a semantic-version range she has tested against.

**Selecting a range.** The `version` field accepts node-semver ranges such as `~2.1.0`, `^2.0`, `>=1.4` or `=2.1.0`. Priya has tested the 2.1 line only, so she writes:

```json
{ "name": "secrets-vault", "version": "~2.1.0" }
```

Because `secrets-vault` comes from a git-backed source, she also checks that its maintainer tags releases, since the tags are what her constraint resolves against.

**A patch and a minor release arrive.** People who have `deploy-kit` installed receive each new `2.1.x` patch of `secrets-vault`. When `2.2` ships, they stay on the 2.1 line.

**Upgrading on her schedule.** Priya tests `deploy-kit` against `2.2`. Once it works, she publishes a new version of `deploy-kit` with a wider constraint:

```json
{ "name": "secrets-vault", "version": "^2.0" }
```

**What about betas?** A range doesn't match pre-release versions such as `2.0.0-beta.1` on its own. Had Priya wanted her plugin to accept that beta, she would have needed to opt in with a pre-release suffix, writing `^2.0.0-0`.